# What a Skill Is, According to skill-creator

The plugin-dev plugin in the GitHub repository anthropics/claude-plugins-official keeps the original text of a skill named skill-creator. The file is `references/skill-creator-original.md`, inside plugin-dev's skill-development skill. skill-creator is a guide for creating effective skills. It is meant for users who want to build a new skill, or update an existing one, that extends Claude's capabilities with specialized knowledge, workflows or tool integrations.

The guide defines skills as modular, self-contained packages that extend what Claude can do by supplying specialized knowledge, workflows and tools. It compares them to "onboarding guides" for specific domains or tasks. In its account, a skill turns Claude from a general-purpose agent into a specialized agent, equipped with procedural knowledge that no model can fully possess.

Four kinds of content are named as what skills provide:

1. Specialized workflows, meaning multi-step procedures for specific domains.
2. Tool integrations, meaning instructions for working with specific file formats or APIs.
3. Domain expertise, meaning company-specific knowledge, schemas and business logic.
4. Bundled resources, meaning scripts, references and assets for complex and repetitive tasks.

This content is packaged in a fixed structure. One file, `SKILL.md`, is required in every skill. It must have YAML frontmatter, the block of metadata at the top of the file, and that frontmatter must include a `name` field and a `description` field. Markdown instructions are also a required part of the file. Everything else is optional and falls under bundled resources, which are sorted into three directories: `scripts/`, `references/` and `assets/`.